**A revoke call timed out: can it be sent again?**

Yes, provided that the call targeted one specific connection. If the first attempt succeeded, the repeat finds nothing to end, and the response from `https://auth.claude.com/v1/oauth/revoke` holds an empty `revoked_connection_ids` list. If the first attempt never took effect, the repeat ends that one connection. The field that gives you this narrow, repeatable behavior is `connection_id`, the `ocon_…` ID stored when the customer linked. Choose it over `user_profile_id` when it's available. This applies to Linked billing, in the Claude Platform OAuth beta.